A support ticket reaches Owen: after a laptop drops off the network and reconnects, his company's assistant stops noticing updated resources until someone restarts it. His code assumed that the server would remember the feed and resume it.

Under the Model Context Protocol (MCP) specification, revision 2026-07-28, recovery is the client's job. A client receives change notifications (list changes, resource updates) by sending a `subscriptions/listen` request, whose reply is a long-lived stream. The state of that stream is scoped to the request. If the underlying channel is lost, the client re-issues the request.

Owen's fix goes into his reconnection code: once a channel is available again, the client sends `subscriptions/listen` anew. The server then sends `notifications/subscriptions/acknowledged`, the stream stays open, and notifications tagged with a `subscriptionId` follow.